**Near-miss report: a reused key name in a Claude CMEK vault**

*Background.* A team's customer-managed encryption key (CMEK) for Claude Platform was an RSA key named `claude-key`, held in a Premium Azure Key Vault called `ops-vault`.

*What happened.* An engineer learned that Anthropic strongly recommends 256-bit AES for every new CMEK key and drafted an `az keyvault key create` command with `--name claude-key --kty oct-HSM --size 256`. A colleague stopped it before it ran.

*Why it was stopped.* Two rules applied. First, `az keyvault key create` with a name that is already taken in the vault adds a new version to the existing key, so the draft would not have produced a separate key. Second, an RSA key already in use for CMEK must not be given an AES version, since moving an existing key to AES isn't currently supported. The AES recommendation covers new keys.

*Outcome.* `claude-key` stayed RSA. For future new keys, the team adopted this Bash template, with a name that no other key in the vault uses:

```bash
az keyvault key create \
  --vault-name ops-vault \
  --name <your-key-name> \
  --kty oct-HSM --size 256 \
  --ops wrapKey unwrapKey \
  --tags anthropic-org-<ORGANIZATION_UUID>=true
```

The template produces an AES key, which requires a Premium vault. `--ops` restricts the key to wrapping and unwrapping, and `--tags` applies the organization tag, built from the lowercase Anthropic organization ID. Where a new RSA key is wanted, the `--kty oct-HSM --size 256` line becomes `--kty RSA-HSM --size 3072` in a Premium vault or `--kty RSA --size 3072` in any vault.